**Missing transcripts from a hack week**

A robotics startup on Claude Enterprise built an internal archive of its engineers' conversations with Claude on their local sessions, so that teams can revisit how a problem was solved. The archive's maintainer finds no transcript content for hack week. The Compliance API, which the archive reads from, had been switched off for those days.

For Claude Enterprise organizations, local session transcript content isn't captured while the Compliance API is off. Turning it back on with the **Compliance API** toggle restarts capture only from that moment. The hack week content can't be recovered later, so retrying the requests or creating a new key changes nothing for those days.

The maintainer can resume archiving content captured after the toggle went back on. Retrieving session transcripts takes a Compliance Access Key, created in claude.ai, with the `read:compliance_user_data` scope.